# How to create a federation rule with curl

A federation rule in the Claude API binds an external OIDC identity to Anthropic. When a verified JWT satisfies the rule's match conditions, an OAuth access token is minted for the rule's target. You create one with `POST /v1/organizations/federation_rules`.

1. Obtain an OAuth access token with the `org:admin` scope, either from `ant auth login --scope org:admin` or from a workload identity federation rule. This endpoint does not accept Admin API keys.
2. Confirm that the issuer and the target service account already exist in your organization, because invalid references are rejected with a 400 error.
3. Send the JSON body. Here the shell variable `OAUTH_TOKEN` holds the token from step 1.

```bash
curl https://api.anthropic.com/v1/organizations/federation_rules \
    -H 'Content-Type: application/json' \
    -H 'anthropic-version: 2026-10-21' \
    -H "Authorization: Bearer $OAUTH_TOKEN" \
    -d '{
          "issuer_id": "fdis_01SDCCSbTxrXDpWc1phhtcfK",
          "match": {
            "claims": {
              "event_name": "push",
              "ref": "refs/heads/main",
              "repository_id": "123456789",
              "repository_owner_id": "987654321"
            }
          },
          "name": "prod-deploy-pipeline",
          "oauth_scope": "workspace:developer",
          "target": {
            "service_account_id": "svac_01SDCCSbTxrXDpWc1phhtcfK",
            "type": "service_account"
          },
          "workspace_id": "wrkspc_01AbCdEfGhJkLmNpQrStUvWx"
        }'
```

4. Read the result. Success is HTTP 200 with an object whose `type` is `"federation_rule"` and whose `id` is a tagged ID such as `fdrl_01SDCCSbTxrXDpWc1phhtcfK`.

The four exact-match pairs under `match.claims` narrow this production deploy rule to push events on the main branch of a single repository: `event_name` fixes the event, `ref` fixes the branch, and `repository_id` with `repository_owner_id` fixes the repository and its owner.

Creation does not check workspace membership. A later token exchange is rejected unless the service account belongs to the resolved workspace, and it is implicitly a member of the default workspace.